**Remove credential** is the menu item that deletes a Claude Tag federated connection (a connected gateway, AWS role, Google Cloud identity, or authorization server) from the bundle that holds it. An admin opens the connection's bundle from the **Bundles** tab and finds the item in the connection's **⋮** menu under **What's in it**. Clicking **Delete** then confirms the removal.